Grading by a human, grading by code and grading by a model are three approaches to evaluating prompts, and Anthropic teaches all of them in a single course. The human approach uses Anthropic's Workbench in the second lesson, the code approach is the third lesson, and the model approach uses promptfoo in the eighth and ninth. Classification gets two treatments: the fourth lesson, and a promptfoo version in the sixth. This is the prompt evaluations course in the anthropics/courses repository on GitHub.